Claude Code's `sonnet` and background requests on Google Cloud's Agent Platform can land in `CLOUD_ML_REGION` or `us-east5` when a setup defines only the `4_5` region variable. The cause is a change from November 25, 2026, in version 2.1.332, which pointed those requests at a different variable. To choose their region, set `VERTEX_REGION_CLAUDE_5_5_SONNET`.

```
VERTEX_REGION_CLAUDE_5_5_SONNET=<region>
```